**`tool_reference`: how a deferred tool reaches Claude**

A `tool_reference` block is a pointer to a tool that Claude has discovered through tool search in the Claude API (Claude 4.5 and later models). Tools marked `defer_loading: true` are excluded internally from the system-prompt prefix. Upon discovery, the API appends a `tool_reference` block inline in the conversation, then expands it into the full tool definition before passing it to Claude. The block's JSON holds a type and the tool's name:

```json
{ "type": "tool_reference", "tool_name": "get_weather" }
```